**Q: If I push a bad server certificate to a Claude Enterprise MCP tunnel, the proxy will flag it, right? I was planning to deploy and watch health status.**

Health status won't catch one important case. The proxy can't detect a server certificate that the tunnel doesn't trust, so the tunnel stack looks healthy while each request fails.

Test the certificate before it goes out. For every server certificate that you issue, confirm that its certificate authority (CA) is active on the tunnel, then use OpenSSL 3 to check trust, hostnames and the key. The same rule covers renewals: check the newly issued certificate, and continue only if it passes.